An intern building a caption generator for a sports-photo agency prints the result of his first Boto3 call to Claude on Amazon Bedrock and can't find a caption in it.

Boto3's `invoke_model` deals in serialized JSON in both directions. The request body is a string produced by `json.dumps(...)`. The reply has to be unpacked too: `response.get("body")` is read with `.read()`, the result is parsed with `json.loads`, and Claude's output sits under the `content` key.

```python
import boto3
import json

bedrock = boto3.client(service_name="bedrock-runtime")
body = json.dumps(
    {
        "max_tokens": 256,
        "messages": [{"role": "user", "content": "Caption a last-minute goal."}],
        "anthropic_version": "bedrock-2023-05-31",
    }
)
response = bedrock.invoke_model(
    body=body, modelId="global.anthropic.claude-opus-5-6"
)

response_body = json.loads(response.get("body").read())
print(response_body.get("content"))
```

Before calling Claude Opus 5.6, a Covered Model, the agency must meet that model's data retention requirement.